A sales-coaching platform has one live workspace that serves paying customers and also runs the team's nightly evaluation scripts. The developer plans to enable safeguards on Friday and worries that calls could start failing afterward.

The worry is justified. Once Enterprise Frontier Safeguards (EFS) is on in a workspace, Anthropic can refuse requests that lack an approved user profile ID. For an existing workspace that carries traffic, three things come before turning EFS on:

1. Get the user profiles of that workspace's customers approved.
2. Send those approved IDs with the customers' requests.
3. Move any other traffic, such as the nightly evaluation scripts, out of the workspace.

It also helps to read what turning on EFS changes, and when Access Transparency (the Compliance API record of data access by Anthropic personnel) turns on, since enabling EFS triggers it.